PKCE (RFC 7636) is mandatory in Claude Platform OAuth, which is in beta. Each authorization request must use it, and the method must be `S256`. A missing PKCE challenge is one cause of the `invalid_request` error. At the code exchange, an authorization code that doesn't match the `code_verifier` gets `invalid_grant`, and that mismatch also uses up the code.